**If one address errors out halfway through a TRES contacts import, I assume the rest still go in?**

Yes. The tres-import-contacts skill, from the TRES Finance plugin for Claude Code, tells Claude not to halt the whole import over a single bad row. When a mutation (the GraphQL call that writes a name or tags to the address book) fails for a particular address, Claude is to log the error and move on to the next row. Every failure is collected along the way and reported in the final summary. So if row 40 of a 142-row file is rejected, rows 41 onward are still attempted, and you see row 40's address and error at the end.